**How the daily-production-report skill identifies machines on a plan**

The `daily-production-report` skill in Claude for Manufacturing counts labelled shapes on a floor plan as machines. Walls, dimension lines, utilities, doors, columns, aisle names and notes are ignored. A box without a label is not presumed to be a machine; it is counted, and the user is asked about it. If machines are marked with codes like `M-04` and the drawing includes a legend or key, the key is read before the machines. The code is kept verbatim as the label, and the asset proposal states that its name came from the key.